**When most of the input is the same cached rulebook**

A board game rules assistant sends a long rulebook with every question, and most of that text is read from the cache. Its dashboard shows daily totals plus a busiest minute of 900,000 input tokens, 700,000 of them cache reads. The developer needs a figure for the **Request higher limits** form on Claude Models on Google Cloud (Anthropic managed).

The right **Input** entry under **Peak tokens per minute** is about 200,000. Tokens read from the cache are left out because, for most models, they don't count toward input-token limits. This is called cache-aware ITPM (input tokens per minute).

Daily totals don't belong in **Input** or **Output**, since both ask for the per-minute peak. A rough estimate is acceptable, and the numbers apply to every model chosen in **Which models?**.